`option.WithJSONSet()` is the Go SDK's way to put `user_profile_id` into a request body manually, which an earlier SDK version on Amazon Bedrock `bedrock-runtime` requires for end-customer attribution. The other SDKs name this option differently:

- Python: `extra_body`
- Java: `.putAdditionalBodyProperty()`
- PHP: `extraBodyParams`
- Ruby: `request_options: {extra_body: {...}}`
- Rust: `.extra_field()`
- TypeScript: `body`
- C#: `MessageCreateParams.FromRawUnchecked()`

The last two replace the entire body, so they must carry all of the request's fields as well as the ID.